A restaurant owner has a binder of house rules for writing menus and supplier emails. She would like Claude to follow them, but she has never set up a folder of configuration files and does not know what format they should take.

She does not need to build the files by hand. An Agent Skill is a folder holding a SKILL.md file of instructions plus supporting resources, and Anthropic offers a route in which the user simply describes what they want. Claude then does three things: it generates the folder structure, formats the SKILL.md file, and bundles the user's resources.

For the owner, that means explaining how she wants menus and emails written and supplying her existing materials. Writing the folder directly remains an option that Anthropic describes for developers who want full control.